**`/model opusplan[1m]` gives me a "not found" error in Claude Code. Did I get the alias wrong?**

Look at your Claude Code version first. Before v2.1.265, the `/model` command rejected the `opusplan[1m]` alias spelling with the `Model '...' not found` error, so on those versions the message doesn't mean you mistyped it.

You have two ways out. Update Claude Code, for which the shell command is `claude update`, and try the switch again. If you're staying on the older version, skip the `/model` command and set the model in your settings or with the `--model` flag instead.